**Does the sample async tool loop cope with programmatic tool calling, or only with my own tools?**

It covers only your own tools, such as its `run_tests` example, plus the wait tool. The Python loop based on the Claude tutorial "Build an async tool loop" leaves out three features: server tools, the MCP connector and programmatic tool calling.

If a Claude Messages API request combines async tools (calls answered with `status: "running"` and completed later) with any of the three, your application has to add the extra cases that apply to requests with server tools. One situation that needs them is ending a running call early when the last response contains a server tool call or an MCP connector call that has no result.